A sales operations coordinator keeps a wiki page that refers to Claude usage reports by title. One title no longer matches anything, and she suspects someone changed it.

Renames of Smart Reports appear in the Compliance API as `claude_insights_report_renamed` activities. The rename is made either by an organization admin or by the delegate who ran the report, which is a member the organization allowed to run reports on a limited scope. Her administrator can list these events from the activity feed:

```
GET /v1/compliance/activities?activity_types[]=claude_insights_report_renamed
```

In each result, `report_id`, for example "insr_01HX...", identifies the report that was renamed, while `actor` and `created_at` show who did it and when. Recording the `insr_` ID on her wiki page beside each title lets her match future rename events to the right entry.